**How should Claude Desktop be installed on Windows for a Claude for Government fleet? We use Intune.**

Deploy the Claude Desktop MSIX package machine-wide. Anthropic publishes Intune scripts, so you have a starting point for your tooling, and it also publishes an offline installer.

Sequence the install after the configuration. On Windows, the required Claude for Government values go in machine policy, including the bootstrap address that points the app at Claude for Government instead of claude.ai. Delivering them before the MSIX package means users land directly on the organization sign-in screen.